**Headers and the parsed message from a single call**

*Do I have to choose? I'd like to inspect the HTTP headers that the Claude API sends back, but my C# code downstream expects a normal `Message`.*

One call gives you both. In the Anthropic C# SDK, insert `WithRawResponse` directly after the client, and `Messages.Create` returns the HTTP response. Read the headers from it, then await `Deserialize()` to get the usual `Message` object.

```csharp
using var response = await client.WithRawResponse.Messages.Create(new MessageCreateParams
{
    Model = "claude-opus-5-6",
    MaxTokens = 1024,
    Messages = [new UserMessageParam { Content = "Summarize HTTP in one line." }],
});

Console.WriteLine(response.RequestID);

Message message = await response.Deserialize();
Console.WriteLine(message.ID);
```

Individual headers are read from `response` with `TryGetHeaderValues`.